Mei runs the web platform for a museum group and wants one place on its domain that announces which AI services exist. Her draft is a single home-made file that mixes the list of services with each Model Context Protocol (MCP) server's connection settings.

SEP-2127, the proposal created on 2026-01-21, describes a division of that work between two formats. The AI Catalog is a decentralized, protocol-agnostic mechanism for identifying AI artifacts, and it is responsible for domain-level discovery. The MCP Server Card is a structured metadata document responsible for MCP-specific identity and connection details, which clients use to actually connect and start performing MCP operations.

Mei can replace her file with an AI Catalog for the domain and a Server Card for each MCP server. A catalog entry can either link to a Server Card or embed it.